The metric a message thread moves on the Claude API is time to first token (TTFT), the wait for a response's first token, as the client experiences it. A thread lets each call after the opening one send only its new messages, so the improvement starts with a conversation's second call. A task consisting of one call gets no benefit, and neither does a wait measured on a task's first call.